`requires_action` and `retries_exhausted` are the two idle reasons that can follow an `exhausted` error from outside a model request (a `session.error` with `retry_status` type `exhausted`) that comes as a thread starts to run again in Claude Managed Agents (beta) with async tools. The idle event has `requires_action` again when the thread was at `requires_action` and a call still waits on you. It has `retries_exhausted` when you had answered the last waiting call, or when the server had resumed its work on a `running` thread.